**Q: I work in ops and mostly want small automations, like a bot or a daily summary. Do people use Replit for that kind of thing, or only for full apps?**

They do use it for automations. Anthropic's Replit case study says Replit created a meta-agent, an agent that builds other AI agents and automations from natural-language descriptions. Some users of Replit Agent 4, the company's Claude-powered agent, describe a workflow in plain English and watch it produce something like a Slack bot that queries GitHub or a daily digest pulling tasks from Linear. The user base also reaches beyond traditional developers: marketing teams build custom analytics dashboards, and sales operations teams create CRM integrations.